**Q: Speech-to-text always mangles technical words for me. Will Claude Code's dictation choke on things like OAuth or my branch name?**

Claude Code voice dictation is tuned for coding vocabulary. Everyday development terms such as `regex`, `OAuth`, `JSON`, and `localhost` are transcribed correctly. The name of your current project and the name of your git branch are also supplied as recognition hints automatically, with nothing for you to configure.

The tuning applies in both recording modes: hold mode (`/voice hold`), where you speak while pressing a key, and tap mode (`/voice tap`), where you tap to start and tap again to send.